A training coordinator at a hotel chain wants front-desk trainees to talk with Claude from their phones and the lobby computers, but to practice only with material they paste in. The revenue analysts need much more: running calculations, producing files and looking things up online.

Custom roles on Claude Enterprise plans separate these conversation capabilities:

- Chat: access to chat on web, desktop and mobile apps.
- Code execution and file creation: running code and creating files in conversations.
- Memory: using memory across conversations.
- Web search: using web search in conversations.

An Owner can create a trainee role that grants only Chat and an analyst role that grants all four. Each feature must be enabled at the organization level first, and both groups' members need their role set to "Custom."